An indie game developer exports builds to an external drive and wants the `build` folder emptied but kept. Claude proposes this command, and the session pauses for approval:

```bash
rm -rf build/*
```

He is surprised, because he runs Claude Code in Manual mode with an allow rule for `rm`, and he started it with `CLAUDE_CODE_DISABLE_MOUNTED_DRIVE_RM_PROMPT=1`. That variable switches off the mounted drive prompt, the one marked `Dangerous rm operation on mounted drive path`.

The cause is the asterisk. With the mounted drive prompt off, an `rm` on a mounted drive path whose target contains a `*` still prompts in this setup, just without the mounted drive reason. He has two ways forward. He can approve the prompt so the command runs as written, or he can ask Claude to name each target without a `*`.